A Ruby MCP (Model Context Protocol) client can launch servers written in Ruby, Python or JavaScript by checking the script's file extension. In the MCP client tutorial for Ruby, a `.rb` script runs with `ruby`, a `.py` script with `python3` and a `.js` script with `node`. Passing any other kind of file produces an `ArgumentError` with the message "Server script must be a .rb, .py, or .js file." The extension is read with `File.extname(server_script_path)`, and the logic lives in the `connect_to_server` method.